The value `"default"` in the `fallbacks` field hands the choice of backup model to Anthropic. It belongs to server-side fallback on the Claude API, under the beta `server-side-fallback-2026-07-01`.

```json
"fallbacks": "default"
```

After a safety classifier refuses, the category of that refusal picks the model. Anthropic defines this routing per model and may change it. Only one level exists, so a refusal from the selected model becomes the response. Because `"default"` has no entry to hold settings, controlling them means naming models in a list.